**The meta block in a math check for understanding**

Anthropic's k12-teacher-skills GitHub repository holds the agent skills included with Claude for Teachers. One of them, `k12-check-for-understanding`, builds a formative check of 1–3 items for a math standard. Its math reference file, `references/math.md`, specifies a meta block, a short set of labelled rows describing the check. The file instructs Claude to write six rows in a fixed order: `Standard`, `Grade`, `Rigor`, `Learning goal`, `Prerequisite standards` and `Leads to`. Templates for the block are kept in a separate file, `references/output.md`.

The first four rows establish what the check measures. `Standard` opens the block with the standard's code and the statement retrieved in Step 2 of the skill. That statement is copied verbatim and is never paraphrased. The same file observes that standard wording is written for adults, which is why the meta block quotes it for the teacher while the items express the idea in students' words.

`Grade` comes second and records the grade the items are written for. `Rigor` follows with one of four labels: Conceptual, Procedural, Application or Mixed. The standard's own verbs settle the label. A verb such as *explain* points to conceptual, *compute* points to procedural, and a standard spanning two aspects is Mixed.

The fourth row, `Learning goal`, is two sentences long. It says what a student who has this understanding can do, scoped to the confirmed focus of the check, and it says how that ability shows up in these particular items.